**Starting with words before code**

A bakery owner wants Claude to turn her notes into recipe cards in a fixed layout. A friend told her she would have to write a program first, so she has put the project off.

A custom skill for Claude needs no code to begin with. It is a folder whose only required file is `SKILL.md`, and scripts are optional. The recommended order is to begin with Markdown instructions and add scripts only when a step needs code.

She should also show the output she expects by including example inputs and outputs, so that Claude can match them:

```markdown
## Example
Input: rye loaf, 500 g flour, bake 40 min
Output:
**Rye Loaf**
Flour: 500 g
Bake: 40 minutes
```

If a later step turns out to need code, she can add a `scripts/` folder at that point.